**Our CI job syncs agent definitions on every merge, even when nothing in them changed. Are we going to pile up hundreds of identical versions?**

You won't. An agent in Claude Managed Agents (beta) is a versioned configuration, and an update creates a new version only when it changes that configuration. The API compares the result of your update with the current version. If nothing differs, it creates nothing and returns the existing version.

One detail matters if your job supplies the optional `version` field: it must match the agent's current version, or the request returns a 409 even when the fields you sent equal the stored values. A sync loop that owns the agent can omit `version` so the update applies unconditionally.